# Decision guide: which access problem is keeping a repository out of Claude?

Claude's GitHub integration can fail to reach private code in two different ways, and each has its own remedy. The symptom points to the one you have.

**You entered a valid repository URL and Claude cannot access it.** The repository is most likely private. Follow the link to the Claude GitHub App, then act according to your role:

- As a GitHub administrator, grant access yourself. You choose between all repos and specific ones.
- Without the necessary permissions, send a request. Your GitHub organization's administrators get an email notification about it, and their approval is what lets you sync and access the repository in Claude.

**GitHub is connected, but a particular organization's private repositories never appear.** That organization may require single sign-on (SSO). Authorization of the Claude app is then done by each user separately, and GitHub hides the organization's private repositories from anyone who hasn't completed it. When Claude detects the situation, a banner in the repository picker prompts you to authorize SSO. Open the **Claude** entry at github.com/settings/applications, look under **Organization access**, and read the button beside the organization:

- "Grant" means you can authorize the app by clicking it.
- "Request" means you lack that permission, and a GitHub organization admin must approve your request from the organization's OAuth application policy settings.

| Symptom | Where to go |
|---|---|
| Valid URL, no access | Claude GitHub App |
| Connected, one organization's private repositories missing | github.com/settings/applications |